**Q: I run an SRE group. I understand Slack's own engineers use Anthropic's coding tool internally, separate from the AI features shipped to customers. Is that right?**

That's right. In Anthropic's customer case study on Slack, Robert Ansel, a Staff Site Reliability Engineer at Slack, said the team uses Claude Code to fix bugs and to help teams move faster. Claude Code is Anthropic's agentic coding tool, which Anthropic describes as understanding a codebase, editing files, and running commands. This engineering use comes in addition to Slack's user-facing AI features enhanced by Claude models, such as AI-Powered Search, Instant Summaries, and AI-Generated Recaps.